**Alerts that never get a response**

Marguerite, a site reliability engineer, has a monitoring bot that posts failure alerts to a Slack channel Claude belongs to. She hoped Claude would comment on each alert, but it stays silent, so she retypes the alerts by hand under her own name.

Claude Tag does not reply to an untagged message that another app or bot posted. It reads such a message only as context, so the alerts reach Claude without triggering a response.

To get a reply, Marguerite should have the monitoring app include `@Claude` in the message it posts:

```
@Claude checkout latency alert fired, please take a look
```

She shouldn't treat this as certain, because in some cases a mention from an app or bot still goes unanswered.